Parity with a workspace API key means reaching every non-administrative Claude API endpoint in one workspace: Files, Skills, Models, Managed Agents along with their sessions, and Messages with token counting and streaming. A workload that authenticates through Workload Identity Federation, exchanging an identity provider JWT for a short-lived token, gets that same reach in its rule's workspace when the federation rule's `oauth_scope` is `workspace:developer`.